**Code review request: my handler for Claude Managed Agents runs every custom tool call the moment it arrives. What's missing?**

The permission check. Your application executes custom tools itself in Claude Managed Agents (beta), so it must read each call's `evaluated_permission` first. On `allow`, run the tool and send the result. On `ask`, approve or deny the call, and run it only if you approved. On `deny`, skip it. Skip as well any call that closed before you got to it, for example after an interrupt.

This Python sketch uses your own helper functions:

```python
def handle(call):
    if is_closed(call):            # e.g. after an interrupt
        return
    outcome = call["evaluated_permission"]
    if outcome == "allow":
        run_and_send_result(call)
    elif outcome == "ask":
        if confirm(call):          # sends allow or deny, returns True if allowed
            run_and_send_result(call)
    # "deny": do nothing
```